Claude users looking for read-only help with Google Analytics 4 (GA4) can find an independent set of skills on the Claude marketplace. Google neither created nor endorses them. Their maker is Automations.app, which publishes them as a plugin under the name GA4 Skills by Automations.app.